To let users sign up or log in with their Claude account, a developer has two things to do, according to Anthropic's December 16, 2026 announcement. The first is to create an app in Claude Console, and the second is to follow the steps given in the docs. Completing them adds support for the beta feature Sign in with Claude.